Claude Tag, the @Claude in a team's Slack channels, offers two ways to see what it can reach. A user can post this question in the channel:

`@Claude what can you access from this channel?`

The alternative is to click Configure, which appears in the footer of any Claude reply. Neither method needs an admin, and the On-Call Kit's TAG-SETUP.md lists both among the things a team member can do alone.